Getting a screenshot ready for Claude's computer use API takes three steps: resize it to fit API limits, encode it as a base64 PNG, and record the dimensions used. The target size can be a fixed 1280x720, the simple and reliable choice, or the largest API-compatible size from `compute_max_api_fit`, which maximizes fidelity. Anthropic's article "Best practices for computer and browser use with Claude" (May 13, 2026) wraps these steps, using PIL's `Image.LANCZOS` for the resize, in a function called `prepare_screenshot`. Its core lines and a call look like this:

```python
resized = screenshot.resize((display_w, display_h), Image.LANCZOS)
buffer = io.BytesIO()
resized.save(buffer, format="PNG")
b64 = base64.standard_b64encode(buffer.getvalue()).decode()
```

```python
b64, display_w, display_h = prepare_screenshot(screenshot, native_w, native_h)
```